A trade association's membership manager has a list of people who signed up for an online talk and wants them entered into Zoom without typing each name. In the Zoom Meetings API these people are webinar registrants, and the call for registering a group is `POST /webinars/{webinarId}/batch_registrants`, operation ID `addBatchWebinarRegistrants`. The reference in the partner-built Zoom plugin (Anthropic's knowledge-work-plugins repository) also covers the follow-up tasks:

```
GET    /webinars/{webinarId}/registrants                  webinarRegistrants
POST   /webinars/{webinarId}/registrants                  webinarRegistrantCreate
GET    /webinars/{webinarId}/registrants/{registrantId}   webinarRegistrantGet
DELETE /webinars/{webinarId}/registrants/{registrantId}   deleteWebinarRegistrant
```

A late sign-up is added alone with the POST on `/registrants`, and the GET on that path lists the registrants. Looking up or deleting one person requires that person's `registrantId`. Batch registration has its own path directly under the webinar, not under `/registrants`.